`GET /v1/organizations/analytics/user_usage_report` is the legacy per-user token usage report for organizations on a Claude Enterprise plan, and it requires an API key with the `read:analytics` scope. It accepts an optional `anthropic-version` header. The response body has five top-level fields: `data`, `data_refreshed_at`, `has_more`, `next_page` and `organization_id`, the last of which is the ID of the organization. New integrations should use `GET /v1/organizations/analytics/usage` instead.

```bash
curl -G https://api.anthropic.com/v1/organizations/analytics/user_usage_report \
    -H 'anthropic-version: 2026-10-21' \
    -H "Authorization: Bearer $ANTHROPIC_API_KEY" \
    -d 'starting_at=2026-09-01T00:00:00Z'
```